**MCP servers with header authentication or no sign-in**

A remote MCP server that checks request headers for authentication, or one that asks for no sign-in at all, needs no OAuth setup when an administrator adds it as a managed server for Claude Desktop. The entry's **OAuth** menu in the Enterprise Admin Console does list an option named **Anthropic-hosted client identity (requires Claude.ai sign-in)**, alongside automatic registration and **Bring your own client**. For these two kinds of server, the menu should stay at **None**.